**`ANTHROPIC_CONFIG_DIR` and `ANTHROPIC_PROFILE` in a Linked billing sandbox**

`ANTHROPIC_CONFIG_DIR` and `ANTHROPIC_PROFILE` are the environment variables that point a sandboxed client at a configuration profile. For an agent that uses a Linked billing customer's OAuth access token (Claude Platform OAuth, beta), set `ANTHROPIC_CONFIG_DIR` to the configuration directory. Set `ANTHROPIC_PROFILE` to `customer`, which selects the profile saved at `configs/customer.json` with the authentication type `user_oauth`.